**We're adding a package registry and the Microsoft 365 connector for Claude Desktop users on Claude for Government. Once they're configured in the portal, is there anything left for the network team?**

Yes, configuring them in the portal is one step, and your network must also allow the traffic. For tools and connectors, give the network team three groups of destinations:

- the hosts you add to the Allowed network hosts setting, such as package registries
- the addresses of any connectors you configure on the Config page, including Microsoft 365 if you set up that connector
- your telemetry collector, if you set one

In your case that means the registry's host and the Microsoft 365 addresses. These come in addition to the Claude for Government host, which carries the app's configuration and model inference.